A communications director reading a legal review of her ad copy finds bracketed labels after every citation and asks whether they could be removed or merged into one note. The marketing-claims-review skill in the `product-legal` plugin of Anthropic's claude-for-legal repository says no: "Never strip or collapse the tags." Each label records where a citation came from.

Citations retrieved by a tool keep their source tag: `[Westlaw]`, `[CourtListener]`, `[FTC site]`, `[NAD]`, `[platform policy]` or the MCP tool name. Web-search citations remain `[web search — verify]`. Citations supplied by the user from substantiation files remain `[user provided]`. Citations from model knowledge carry one of three tiers, `[settled]`, `[verify]` or `[verify-pinpoint]`. The skill's reasoning is that this tiering surfaces the real verification work, because "a reader who verifies everything verifies nothing."